A team lead is tired of hand-approving every small network request from agents in OpenShell sandboxes and asks which ones could clear without her. NVIDIA's OpenShell Policy Advisor guide (v0.1.2) says proposals against hosts where no credential is in scope can auto-approve, while any credentialed reach or capability change goes to human review by design. Auto-approval is opt-in through `proposal_approval_mode`, whose default is `"manual"`. A reviewer enables it fleet-wide or for one sandbox:

```
openshell settings set --global proposal_approval_mode auto
openshell settings set <name> proposal_approval_mode auto
```

The gateway then approves a proposal when its prover, which examines each proposed change, finds nothing new. The guide tells agents to prefer L7 (application-layer) REST rules for REST APIs, because the prover can precisely describe the change: which method was added on which path.